"Caching the prompt saves two seconds," reads a draft proposal for speeding up a contract-drafting tool on the Claude API. The author got that figure by guessing from the length of the prompt, and no request was ever timed.

The number should come out. In latency work on the Claude API, figures in seconds come only from actual timing, because an estimate must not look like a measurement. A change that has not been timed is sized relatively, as largest, medium or small. The revised proposal might rank prompt caching as largest and trimming unused input as small, with evidence from the code for each ranking.

To earn a figure in seconds, the author times the current setup beside the change, on the same tasks and from the same client, within one run. If the difference is inside the noise, the result is "can't tell".